**Q: In plain terms, what does Tribe AI's Brand Voice plugin do?**

According to its README, Brand Voice turns scattered brand materials into enforceable AI guardrails, meaning rules that AI-written content has to meet. It does this in three moves. First, it searches across Confluence, Google Drive, Box, SharePoint, Slack, Gong and Granola to discover how a company actually communicates. Second, it creates LLM-ready brand guidelines, that is, guidelines written for a large language model to follow. Third, it validates every piece of AI-generated content against those guidelines. The plugin is built for Claude Cowork, and the README sums up the aim for Claude this way: "It writes like you."